A travel company is reorganizing its Google Cloud projects and wants the safety data from its itinerary-planning assistant to land in a differently named bucket. The engineer's plan is to create a few candidate buckets, connect them, and switch over the weekend.

The current bucket is Google Cloud Storage used as customer-owned storage with Enterprise Frontier Safeguards (EFS), a beta feature of Claude Platform. For Google Cloud Storage, Anthropic limits the number of buckets, so a move begins with a conversation: the company talks to its Anthropic account team before moving to a new bucket.

The same step applies to an organization on Amazon S3 that wants to move to a Google Cloud Storage bucket, for the same reason. The engineer puts the account team contact at the top of the migration plan, ahead of the switch.